Cache writes and cache reads are the two caching charges in Claude prompt caching. A cache write happens when new content is stored, and with the 5-minute TTL (the lifetime of the entry) it costs 25 percent more than base input tokens. A cache read happens when stored content is used, and it costs much less than uncached input. The general read rate is 10 percent of the base input token price, but read pricing differs by model, so no one figure applies to every Claude model.